A junior estimator receives a reply holding both a price for the customer and a breakdown of costs. He is nervous about forwarding the wrong half.

In the Claude for Manufacturing plugin, the two halves are labeled. The customer's document sits in a block marked `=== CUSTOMER QUOTE — SENDABLE ===`. Everything internal sits outside that block: internal notes, assumptions about pricing policy, candidate supplier lists, what is paid today, and the figures block. The internal cost sheet has delimiters of its own:

```
=== INTERNAL COST SHEET — NOT FOR CUSTOMER ===
…
=== END ===
```

The plugin marks both so that the two documents are explicit and a reader never has to guess which is which. The estimator forwards the sendable block and keeps the cost sheet inside the plant.